Drawing a single line above the Claude Code prompt is done with the `ui.render` hook and this component filter:

```text
{component: "AbovePrompt"}
```

Keeping that line current takes two more hooks. A reading on `session.start` lets the band appear before any turn has run, and a reading on `turn.complete` refreshes it once each main-loop turn ends, while turns made by subagents are ignored. Those are the three hooks used by Token Weather, a mod in the anthropics/claude-code-playground repository that forecasts context-window use.